Token buffering is a technique for web UIs that render a streamed Claude response. The interface collects a few tokens and draws them together, in place of updating the page for each one. Its purpose is to avoid excessive DOM updates. A Claude API stream fires a `content_block_delta` event for each token or chunk, so TypeScript developers building a browser front end should consider adding this small buffer ahead of rendering.